Adspirer Search Ads is a plugin listed on the Claude marketplace at claude.com. It acts as an agent for PPC (pay-per-click advertising) and paid search, and it works with two ad platforms: Google Ads and Microsoft Advertising, also called Bing Ads. Its listing names four jobs. The plugin does competitor ads research, plans search advertising campaigns, launches them, and runs them autonomously.